Tomasz builds a recipe assistant for a cooking school. He has Claude pick the best passages by reading short summaries, then passes those same summaries along for the final answer. Students get replies without quantities or oven temperatures, because his summaries leave them out.

The Claude Cookbook guide "Retrieval augmented generation" (July 2, 2024) uses different text for the two jobs. Reranking, where Claude (`claude-haiku-5-5` in the guide's code) orders search results by relevance, runs on document summaries. The context string that the Python function `retrieve_advanced` builds afterward takes each selected chunk's `chunk_heading` and `text` and wraps them in `<document>` tags:

```python
new_context = ""
for result in reranked_results:
    chunk = result["metadata"]
    new_context += (
        f"\n <document> \n {chunk['chunk_heading']}\n\n{chunk['text']} \n </document> \n"
    )
```

With this split, Tomasz's summaries decide which chunks are chosen, and the answering prompt receives the heading and text of each chosen chunk.